`allow_any_value` is a field on a Claude Enterprise project tag key (beta), the category such as `cost_code` used to label claude.ai projects. It determines which values a project can take for that key. With `false`, only values on the tag key's list are allowed, which claude.ai shows as **Predefined values only**. With `true`, any valid value is allowed except archived values, which claude.ai shows as **Any value**.